Stopping background workflow runs on a self-hosted Claude Managed Agents server is permanent, because a run you end can't resume. These runs belong to dynamic workflows, which are in beta. After listing open runs with `sched ... runs`, repeat the command with a different ending. `end-run <session-id> <run-id>` stops one, and `end-run <session-id> --all` stops every run in the session, as in this Kubernetes example:

```bash
kubectl -n cma-server exec deployment/cma-server -- /usr/local/bin/cma-server sched -config /etc/cma-server/config.yaml end-run <session-id> --all
```

Servers whose values file has `earlierNames: true` need the earlier object names here.